Which call needs a reply after a tool search turn in the Claude API? Only the call to the discovered tool does. If Claude finds `get_weather` and emits the block below, the developer runs it and sends a user message with a `tool_result` for `toolu_01XYZ789`.

```json
{
  "type": "tool_use",
  "id": "toolu_01XYZ789",
  "name": "get_weather",
  "input": { "location": "San Francisco", "unit": "fahrenheit" }
}
```

The search that came before it was already carried out server-side. Its ID has the form `srvtoolu_...`, and answering that ID with a `tool_result` causes the whole follow-up request to be rejected.